**Q: I'd assume even a bland chatbot beats leaving your Instagram followers unanswered. Is that what ChatPlace found when it started automating replies?**

No, ChatPlace's team reached the opposite conclusion: generic chatbot text was worse than no chatbot at all. Anthropic's case study on the company, which builds AI tools for solo Instagram creators, describes early experiments with models other than Claude. Those produced responses that creators' audiences immediately read as robotic, and once that happened, the creator's trust with paying customers and followers eroded. The team regarded this problem of voice as the first of two ways it felt AI was failing creators. The second was access, since useful tools demanded extensive prompt engineering.